The shell test passed, and now a surf-forecast app's developer must turn the AWS command into Python for an ECS task. The command asked AWS Security Token Service (STS) for an identity token for Claude API Workload Identity Federation (WIF), which exchanges that token for Anthropic access.

Anthropic's examples use identical settings in the AWS CLI and boto3. `--audience "https://api.anthropic.com"` becomes `Audience`, written as a list. `--signing-algorithm RS256` becomes `SigningAlgorithm`, and `--duration-seconds 300` becomes `DurationSeconds`. The region, `--region us-east-1`, moves to the client constructor as `region_name`:

```python
import boto3


def get_sts_web_identity_token() -> str:
    sts = boto3.client("sts", region_name="us-east-1")
    resp = sts.get_web_identity_token(
        Audience=["https://api.anthropic.com"],
        SigningAlgorithm="RS256",
        DurationSeconds=300,
    )
    return resp["WebIdentityToken"]
```

The JSON Web Token itself sits under the `WebIdentityToken` key of the response, the same field that the CLI selects with `--query WebIdentityToken`.